**I want a coding agent that works on my repo and deals with pull requests. What does Claude Managed Agents give me for GitHub?**

GitHub access in Claude Managed Agents has two parts, and your use case touches both. First, repositories are mounted in the sandbox, the environment where the session's tools and code run, so the agent has the repository's files there. Second, the GitHub MCP server is what the session uses for pull requests.

In a bug-fixing session, for example, the agent works on the code in the mounted repository and turns to the GitHub MCP server for the pull request.